**`AnthropicBedrockCredentialsHelper.FromEnv()` in C#**

`AnthropicBedrockCredentialsHelper.FromEnv()` is awaited to obtain the AWS credentials passed to `AnthropicBedrockClient`, the C# SDK client for Claude on Amazon Bedrock. The `?? throw` clause below stops the program when nothing is configured. Claude Opus 4.6 and other models numbered 4.6 or lower don't support API version `2026-10-21` on Bedrock, the latest SDK's default, so pin the last major SDK version before it.

```csharp
using Anthropic.Bedrock;
using Anthropic.Models.Messages;

AnthropicBedrockClient client = new(
    await AnthropicBedrockCredentialsHelper.FromEnv()
    ?? throw new InvalidOperationException("AWS credentials not configured.")
);

var response = await client.Messages.Create(new MessageCreateParams
{
    Model = "global.anthropic.claude-opus-4-6-v1",
    MaxTokens = 256,
    Messages = [new() { Role = Role.User, Content = "Hello, world" }],
});
```